The Claude Enterprise Analytics API and the claude.ai analytics dashboard both report less about skills and connectors when an organization uses customer-managed encryption keys (CMEK). Usage in chat is left out, including chat in the unified Claude experience, which combines chat and Cowork. Custom connector names are hidden, and a placeholder replaces custom skill and custom plugin names. Claude smart reports and Claude Code contribution metrics from GitHub (beta) are off whatever the organization's settings say.